Canva autofill, which populates a template's fields, silently renders empty placeholders in two cases: a field value is missing, or the referenced `asset_id` doesn't exist. This is according to the gotchas file of the social-content-engine skill in Anthropic's small-business plugin. The file describes the result as a professional-looking template with blank white rectangles where the product photo and headline should be.